**`/usage` and the usage-credits spend row in Claude Code**

`/usage` changed in Claude Code 2.1.236, released on August 19, 2026. The command began showing the usage-credits spend row for members of Team and Enterprise plans. It also began showing a capped row at 0% before anything has been spent, so that row is present even when spending has not started.